**Q: I'm new to the Claude API. Do I have to switch on some reasoning mode so Claude Haiku 5.5 thinks before answering?**

No. Claude Haiku 5.5 uses adaptive thinking, and it is enabled by default, so a request that says nothing about thinking already has it. "Adaptive" means the model makes two decisions itself: whether to think at all, and how much thinking to do. This capability is new compared with Claude Haiku 4.5. When Claude Haiku 5.5 does think, the response can include `thinking` content blocks ahead of the answer text. If you want to shift the balance between quality, speed and cost, the optional `effort` parameter is the control for that.